An AWS IAM policy on Claude Platform on AWS can deny `aws-external-anthropic:Create*`, `Delete*`, or `Archive*` and still permit credentials inside a vault to be added, removed, or archived. Creation uses `POST /v1/vaults/{id}/credentials`, an update uses `POST /v1/vaults/{id}/credentials/{id}`, archiving uses `POST /v1/vaults/{id}/credentials/{id}/archive`, and deletion uses `DELETE /v1/vaults/{id}/credentials/{id}`. All four are authorized by `UpdateVault`, which those wildcards do not match. To close every write route under `/v1/vaults`, deny `UpdateVault` along with `CreateVault`, `ArchiveVault`, and `DeleteVault`.